A graduate student, Jonas, has one enormous Claude Code conversation about his simulation code. To save usage, he has been writing his own recap in a notes file and pasting it into fresh conversations. One day a dialog at resume time offers an option called **Resume from summary**.

That option covers what his notes file was for. Selecting it continues the work from a saved background summary, which uses less of his usage limit. This dialog is different from the "Resume this conversation?" dialog, which estimates the share of the 5-hour usage limit that a saved conversation alone would use.

The two are linked in one way that Jonas should know before dismissing anything. If he selects **Don't ask again** in the dialog that has **Resume from summary**, he also turns off the "Resume this conversation?" dialog.